# Design note: where the MCP Inspector looks before it acts

Several MCP Inspector features let a person examine a Model Context Protocol server before anything is run, saved or changed.

**Registry imports are previewed.** Importing a server's MCP Registry `server.json` displays the exact command and every environment variable's value before the entry is saved. A variable like `NODE_OPTIONS` or `npm_config_registry` can change what that command runs, so it is marked as runtime control and needs confirmation before the server is added.

**Foreign configs stay untouched.** Launching with `--config` is read-only and leaves the catalog, the Inspector's writable server list, out of the picture. The named file is never written, seeded or migrated:

```bash
mcp-inspector --config ~/Library/Application\ Support/Claude/claude_desktop_config.json
```

**App security is probed without a call.** An MCP App is a tool with a UI widget. Its `csp` and `permissions`, plus `domain` when one is declared, belong to the UI resource and not to the tool. For that reason `--app-info` reads the resource and never invokes the tool:

```bash
mcp-inspector --cli --transport http --server-url https://example.com/mcp \
  --method tools/call --tool-name <tool> --app-info --advertise-apps
```

The answer is one JSON line on stdout, with exit code `0` for a tool that has an app and `2` for one that does not.

**URL-driven actions require the token.** The web Inspector can open a widget from a deep link:

```
http://127.0.0.1:6274/?serverUrl=<encoded url>&transport=http&autoConnect=<TOKEN>&openApp=<tool>&appArgs=<base64url(JSON)>&autoOpen=<TOKEN>
```

Because `autoOpen` fires a tool call straight from the address, it is gated exactly like `autoConnect`, and both parameters have to carry the session token.